**I pushed `inferenceIdpOidc` through server-managed settings and Claude Code shows no company sign-in. What did I miss?**

Server-managed settings are one of the places where Claude Code ignores that key. `inferenceIdpOidc`, the setting that has developers sign in to an LLM gateway with company accounts, has Managed scope and is picked up only from a source that lives on the machine. Three sources qualify: the `managed-settings.json` file, the macOS plist, and the Windows HKLM registry. Besides server-managed settings, Claude Code also disregards the key in a per-user registry policy and in the output of a policy helper. Move it into one of the three on-machine sources, and check that the machines run Claude Code v2.1.347 or later.